**Q: Part of my Claude Code plugin doesn't load, and the folder has a few links in it. How do I find out whether those are being ignored?**

Run `claude plugin validate`. Claude Code 2.1.325 (November 13, 2026) made two matching changes: plugin loading began skipping some unsafe paths and links in a plugin's folder, and `claude plugin validate` began reporting them. Since loading skips those entries, the validate command is where you can see them called out. The release note said "some" unsafe paths and links, so it didn't claim that every link in a plugin folder is affected or that the check covers every unsafe case.